**How to price a Kling video in the QuickDesign CLI**

Kling 3 Pro, a video model available through QuickDesign's command-line tool (`@quickdesign/cli`), has no single price. The QuickDesign skill lists its cost type as `duration_lookup`, meaning that each duration has its own discrete cost, and it advises checking that cost before submitting a job.

**Step 1: choose a length.** Kling 3 Pro supports durations from 3 to 15 seconds, with a lookup for each second.

**Step 2: ask for the cost of that length.** The general form is `quickdesign cost kling-3-pro -d <n>`, where `<n>` is the number of seconds. For a five-second clip:

```bash
quickdesign cost kling-3-pro -d 5
```

**Step 3: read the model's live entry.** This command lists the video models and uses `jq`, a JSON filter, to keep only the one whose slug is `kling-3-pro`:

```bash
quickdesign video models | jq '.data[] | select(.slug=="kling-3-pro")'
```

**Step 4: compare the Kling family.**

```bash
quickdesign cost --category video | grep kling
```

The skill explains the siblings as follows. `kling-3-standard` costs less and produces simpler animation, which makes it the choice for loops where the extra quality of Kling 3 Pro isn't worth paying for. `kling-o1-edit` is a niche edit operation priced at a fixed 64cr. The older `kling-2.6-pro`, `kling-2.1-pro` and `kling-2.1-standard` are retained for users with prior workflows, and new work should default to a `kling-3-*` model.